An events producer runs online panel discussions and has two wishes. She wants the speakers' videos arranged in her own layout, and she wants graphics placed over a host's camera picture. Her developer has to work out which Zoom feature does each.

Both come from the Layers API, part of the Zoom Apps SDK (`@zoom/appssdk`) for web apps running inside the Zoom client. The zoom-apps-sdk skill in the Zoom plugin of Anthropic's knowledge-work-plugins repository describes two modes. Immersive mode renders custom video layouts, which fits the panel arrangement. Camera mode renders virtual camera overlays, which fits the graphics over the host. The skill gives each mode its own example, `examples/layers-immersive.md` and `examples/layers-camera.md`, and covers rendering for both modes in `references/layers-api.md`.